**Are Vapi and Claude pitched only for answering incoming support calls?**

No. The page for the on-demand webinar "Voice and Intelligence: Building the Human Interface for Customer Experience" describes a wider range. It says the use cases that Vapi and Claude are "uniquely suited for" run from inbound support to outbound qualification and complex multi-step tasks. Incoming support is one end of that span, alongside outbound qualification and tasks that take several steps. That characterization is the webinar page's claim, and the use cases are among the topics listed for the conversation between Vapi's Nikhil Gupta and Anthropic's Marius Buleandra.